**No SDK retry at `schema_enforcement_failed`**

`schema_enforcement_failed` doesn't trigger a retry in the Claude SDK. When a model later than Claude 5.5 ends a structured outputs response with this stop reason, meaning the output didn't match the schema, the SDK doesn't send the request again. The request is valid and can succeed on another attempt, so discard the response and resend it from your own code.